An online furniture retailer generates product descriptions through the first-party Claude API and is moving the workload to either AWS or Google Cloud. The developer planning the move wonders whether data will be kept under different rules afterward, and whether the company can still have prompts left unstored.

Claude Platform on AWS and Claude Models on Google Cloud (Anthropic managed) both follow the same data retention policy as the first-party Claude API. On both, legacy zero data retention (Legacy ZDR) is available on request; under it, Anthropic does not store prompts or responses at rest after the response is returned, except to comply with law or combat misuse. The developer asks the company's Anthropic account representative, and ZDR is enabled per organization.

Amazon Bedrock and Claude Models on Google Cloud (Google managed) are different: there the cloud provider is the data processor, and its own retention documentation applies.